**New to this. I call the sample's refresh function and the access token often doesn't change. Broken?**

That's expected while the token has plenty of life left. Anthropic's full Linked billing refresh sample (Claude Platform OAuth, beta) refreshes when a customer's access token has less than 10 minutes left. The Python version sets that margin as a constant:

```python
REFRESH_MARGIN_SECONDS = 600
```

The margin also sets your schedule. Call the refresh function, `refresh_connection()` in Python, for each customer more often than every 10 minutes, so that a call always lands inside the margin. With a longer interval, the final 10 minutes could pass between two calls, and the access token would expire without being refreshed.